# Decision guide: what a hook does when the settings file is missing

A Claude Code plugin that follows the plugin-settings skill (plugin-dev toolkit) reads its configuration from a user-managed file such as `.claude/my-plugin.local.md`, where `my-plugin` stands for the plugin's name. The file may not exist in a given project. The skill shows two ways to respond.

**If a missing file means the plugin is not configured, exit.** This is the quick-exit pattern, in which the hook stops with status 0:

```bash
if [[ ! -f ".claude/my-plugin.local.md" ]]; then
  exit 0  # Not configured
fi
```

The ralph-loop plugin works this way, according to the skill. Its hook `stop-hook.sh` exits quickly when `.claude/ralph-loop.local.md` is absent, since no loop is active. Only with the file in place does it go on to read the iteration count and `max_iterations`, extract `completion_promise` for ending the loop, take the file body as the prompt to feed back, and update the iteration count each time around.

**If the plugin is to run anyway, fall back to defaults.** The skill advises providing good defaults for when the settings file doesn't exist, and keeping the settings simple. Here `$STATE_FILE` holds the file's path:

```bash
if [[ ! -f "$STATE_FILE" ]]; then
  # Use defaults
  ENABLED=true
  MODE=standard
else
  # Read from file
  # ...
fi
```

**If the file is there, parse it.** The skill's pattern for pulling out the YAML frontmatter, the fields enclosed by the `---` markers, prints those lines and leaves the markers out (`$FILE` is the path):

```bash
FRONTMATTER=$(sed -n '/^---$/,/^---$/{ /^---$/d; p; }' "$FILE")
```